**$0.6824 versus $0.1436 for the same ledger question**

Answering one question about a 5,000-row claims ledger cost $0.6824 when the whole CSV was pasted into a Claude API prompt, a request of 135,201 input tokens. A second method brought the cost to $0.1436, with 19,764 input tokens and 1,790 output tokens, a 79% reduction. That method uploaded the ledger through the Files API and let Claude query it with the code execution tool. The figures appeared in Anthropic's cost optimization cookbook on August 9, 2026, and they cover token charges alone, not sandbox container time.